The board chair of a small health outreach charity hears that the development director plans to use Claude for grant work. He asks a direct question: will something go out to a funder that no person has read?

The director can answer by showing him how "Find funders and report on grants with Claude for Nonprofits", a workflow on Claude Academy, is built. Each step has the same shape. The user asks Claude for research or for a first draft, and that work is based on the organization's own documents. The user then reviews the result before using it. Under this pattern, Claude's research on funders and its draft of a grant report both pass through a staff member's review first. If the director follows the workflow as written, she reads every piece of research and every draft before it is used.